**Reporting a tool's output to Claude and tying it to the right call**

After a weather tool returns "15 degrees", the application must tell the Claude API which call that value answers. It copies the `id` from Claude's `tool_use` block into `tool_use_id` and may place the output in `content`. Had the tool failed, or had the call been invalid, it could add the optional flag `is_error` with the value `true`. The block that carries these fields has the type `tool_result`:

```json
{"role": "user", "content": [{"type": "tool_result", "tool_use_id": "toolu_01A09q90qw90lq917835lq9", "content": "15 degrees"}]}
```